**Q: Our app is still on Claude Opus 4.8. If we upgrade open conversations and later have to revert, what happens to the reasoning each way?**

The upgrade keeps it, whichever model you choose. Every Claude model reads thinking blocks (the reasoning returned in assistant turns) from Claude Opus 4.8, Claude Sonnet 5, Claude Haiku 4.5, and earlier Opus, Sonnet, and Haiku models.

The revert is narrower. Models in that group read blocks only from each other. If a conversation goes from Opus 4.8 to Claude Opus 5.6 and back, Opus 4.8 still reads its own earlier blocks, but the API drops the ones Opus 5.6 wrote. The same happens if you revert to Sonnet 5 or Haiku 4.5. The dropped blocks aren't billed and don't fail the request.